Pointing to documentation, showing example code and explaining architectural patterns became the ways engineers at one company supplied context to their AI coding assistants. The habit followed from a framing they were taught, in which the AI resembles a "new, capable engineer" fluent in every programming language yet missing business context, unfamiliar with the codebase and unaware of "the Stripe way of doing things." Anthropic's customer case study on Claude Code credits this mental model to Stripe's developer infrastructure team.